# Decision guide: is the Managed Agents TypeScript MCP server the right shape?

The quickstart at `managed-agents/mcp-server-typescript` in the anthropics/claude-quickstarts repository wraps the Claude Managed Agents Sessions API in a thin MCP server. Through it, the agents already in a workspace behave like tools that Claude Desktop, Claude Code or claude.ai can start and chat with. Three questions decide how to use it.

**Who is it for?**

- *You want to operate your own workspace from a chat window.* Use this quickstart. Its README names the design the "remote-control" shape: raw session primitives drive every agent that the server's credentials can reach.
- *You want to hand a single agent to other agent platforms.* The README says to build the other common shape instead. That shape publishes one agent as a purpose-built tool, for example `ask_research_specialist`, and adds per-caller keys and a continuation token for turns that outlast the client's timeout.

**Will it go on a network?** If so, weigh the README's warning about the HTTP server's bearer token. Its holder can list, read and run every agent in the workspace that the server's Anthropic credentials belong to, and those credentials are billed. `ALLOWED_AGENT_IDS` and `ALLOWED_HOSTS`, both in `.env.example`, narrow that reach.

**Do you want Claude to lead the setup?** The guided route is three commands:

```bash
cd managed-agents/mcp-server-typescript
bun install
claude "walk me through setting this up"
```

Claude reads `skill.md`, the quickstart's file of mental model, setup for both clients, gotchas and debugging. It asks which client you are targeting and then follows the path for that client.